Dmitri runs release engineering for a mobile app. His script starts one Claude Code conversation about the changelog and a second about failing tests. Later it sends a follow-up meant for the changelog, and the reply talks about tests.

The cause is the `--continue` flag, which picks the most recent conversation in Claude Code's non-interactive mode (`claude -p`). Here the most recent one was the test conversation. With multiple conversations in play, the fix is to capture the session ID of the one he needs and pass it to `--resume`, which continues that specific conversation.

```bash
changelog_id=$(claude -p "Draft the changelog" --output-format json | jq -r '.session_id')
claude -p "Investigate the failing tests"
claude -p "Shorten the draft" --resume "$changelog_id"
```

The last command goes to the changelog conversation even though the test conversation started after it.